Model IDs for Claude Opus 5.6 differ by platform in one case. `claude-opus-5-6` is the ID on the Claude API, on Claude Platform on AWS, and on Claude Models on Google Cloud in both its Anthropic managed and Google managed versions. Amazon Bedrock is the exception: its `bedrock-runtime` endpoint takes `global.anthropic.claude-opus-5-6`. The `global` prefix in the Bedrock ID lets AWS route requests worldwide.